**Q: We've run server-side fallback before and know sticky routing. A new service uses client-side fallback instead. What stops turn two from going back to the Claude model that declined turn one?**

The fallback state does. Client-side fallback on Claude Platform retries a refused request on another model from the client, and it relies on its fallback state to keep the following turns with whichever model answered.

Both approaches aim at the same result, a conversation that stays on the model that took over, and they differ in the mechanism: sticky routing belongs to server-side fallback, and fallback state belongs to client-side fallback. For example, if Claude Fable 5.1 declines and `claude-opus-5` answers through client-side fallback, the fallback state is what keeps the later turns on `claude-opus-5`.